**Q: I have to draft our policy for skills, plugins and the like in Claude Enterprise. Where do I start?**

Build the policy around three questions, because governing customizations comes down to them. First, what are customizations allowed to do when they run? For a skill, that depends on capabilities such as running code, searching the web, or reading files. Second, who can create them, and who can use them? Creating and using skills is an organization-wide setting, while a custom role's capabilities decide who can build and who can share. Third, how do they move from the member who built them to everyone else? For skills, distribution controls govern that spread and make up your posture, the organization's rule for who may create, share, and scale customizations.